Writes to the Claude API skill's extracted directory still trigger a permission prompt, because that directory lies outside the user's project, whereas a file can land silently in the working directory. The difference matters for eval report builders, which run unattended each round on the user's standing approval. For that reason a same-named script found in the project, or copied there, is never executed. The skill directory is the only place to look for `build-report.mjs`, and `build-report-lite.mjs` is the fallback.